**`ANTHROPIC_DEFAULT_HAIKU_MODEL` and background tasks on Agent Platform**

`ANTHROPIC_DEFAULT_HAIKU_MODEL` moves Claude Code's background tasks, such as session title generation, onto Haiku when Claude Code runs on Google Cloud's Agent Platform, formerly Vertex AI. Its value must be a model ID that is available in the project. Background tasks use the small/fast model, normally Haiku-class, but on Agent Platform Claude Code uses the default Sonnet model for them, since Haiku may not be enabled in every project or region.

```bash
export ANTHROPIC_DEFAULT_HAIKU_MODEL='claude-haiku-4-5@20251001'
```